Precomputed embeddings come with the seed fixture of the Claude Cookbook's MongoDB Atlas recipe for Claude Managed Agents, so no embeddings provider is needed to run it. A provider matters only for live embedding and reranking, and there are two choices. The MongoDB Atlas AI endpoint, covering `/v1/embeddings` and `/v1/rerank`, is selected with `MDB_ATLAS_API_KEY`, while the `voyageai` SDK is selected with `VOYAGE_API_KEY`. One of the two is enough. The reranker second stage is then switched on with `ENABLE_RERANK=1`.